Setting a workspace rate limit on the Claude API creates a ceiling, not a reservation. Take a model for which the organization has 2,000,000 input tokens per minute, with one workspace held to 1,500,000. At its full limit, that workspace leaves 500,000 for the others. At 1,000,000, it leaves 1,000,000. While it uses nothing, the remaining workspaces can draw on all 2,000,000.